Two kinds of value are valid for the `openTelemetry` option of the Anthropic TypeScript client constructor. An object configures OpenTelemetry tracing for that client, for instance by naming a tracer provider and a content mode. The boolean `false` produces a client with tracing off.

```typescript
// provider is an OpenTelemetry tracer provider created earlier
const client = new Anthropic({
  openTelemetry: { tracerProvider: provider, traces: { contentMode: "content" } },
});
const quietClient = new Anthropic({ openTelemetry: false });
```